**Sending a PDF so that Claude's answer points back into it**

Say you have a PDF called earth.pdf and want Claude's answers to show which passages they rely on. In Python with the Claude API, you put the PDF data in a base64 source, label it as `application/pdf`, give it a readable title and turn on source tracking. The structure that does all of this is a `document` block with citations enabled:

```python
{
    "type": "document",
    "source": {
        "type": "base64",
        "media_type": "application/pdf",
        "data": file_bytes,
    },
    "title": "earth.pdf",
    "citations": { "enabled": True }
}
```